Choosing which tool calls need approval happens first at agent creation in the Claude Managed Agents beta, and the choice isn't final: updating the agent changes its permission policies afterward. The policies live in the agent's `tools` configuration (`Tools` in C# and Go). In Python, a value to pass as `tools` when creating an agent looks like this:

```python
tools = [
    {
        "type": "agent_toolset_20260401",
        "default_config": {"permission_policy": {"type": "auto"}},
    },
]
```